A marketing copy tool worked until its developer swapped in a different Claude model. The request body, which set a fixed token allowance for reasoning, stayed as it was. Now the Claude API rejects every call with a 400 `invalid_request_error`:

```text
"thinking.type.enabled" is not supported for this model. Use "thinking.type.adaptive" and "output_config.effort" to control thinking behavior.
```

Thinking type `"enabled"` with `budget_tokens` is extended thinking, a deprecated setting for earlier models. This message means that the chosen model has no extended thinking, so adjusting the budget number won't help.

The developer needs to migrate the request from the fixed budget to adaptive thinking, using thinking type `"adaptive"`, and control thinking behavior with `output_config.effort`. Extended thinking remains supported on `claude-mythos-preview`, `claude-haiku-4-5-20251001`, `claude-opus-4-6`, `claude-sonnet-4-6` and `claude-opus-4-5-20251101`.